When a Go service needs an organization's artifact activity, the endpoint is GET `/v1/organizations/analytics/artifacts`, the item type is `anthropic.AnalyticsArtifactActivity`, and the Anthropic Go SDK method is `client.Organization.Analytics.Artifacts.List`. For skill activity, the endpoint is GET `/v1/organizations/analytics/skills`, the item type is `anthropic.AnalyticsSkillActivity`, and the method is `client.Organization.Analytics.Skills.List`. Results from either one come in a `*pagination.PageCursor` page.

```go
// client is the SDK client, ctx is a context.Context
var artifactQuery anthropic.OrganizationAnalyticsArtifactListParams
artifacts, err := client.Organization.Analytics.Artifacts.List(ctx, artifactQuery)

var skillQuery anthropic.OrganizationAnalyticsSkillListParams
skills, err := client.Organization.Analytics.Skills.List(ctx, skillQuery)
```